Do you have to set `anthropic-beta` when working with vaults, deployments or memory stores from the command line? With the Anthropic CLI (`ant`), you don't: the correct header goes out automatically, and `--beta <header>` exists only for the case where you want to override it. The same holds for agents, sessions and environments. What you do need is the right resource name, because these beta resources of the Claude API are all addressed under the `beta:` prefix:

```sh
ant beta:agents retrieve --agent-id agent_01...
```